Help desk lead Farah gets a puzzling ticket. A budget analyst is in the Finance directory group, which has a locked setting in Claude for Government Config, yet he sees a different value from his teammates.

A group lock (set with **Must use this value** on a group's setting) does not keep anyone on that group's settings. Only one group's settings apply to any person: those of their highest-priority group that has any configuration, meaning any setting set or locked for it tenant-wide or in that person's organization. The analyst also belongs to Managers, which ranks higher and has configuration, so the Managers settings apply to him and the Finance lock does not.

Farah's options lie with the tenant administrator, who sets the priority order on the Identity and access page, or with his memberships in the identity provider.